**Decision guide: whether What If the Refiner Built This fits the job**

Lex from SigmaStudioz publishes a Claude marketplace plugin called What If the Refiner Built This. The questions below match a situation against what its listing describes.

*Does the thing already work?* The plugin's stated subject is something that functions today, and its goal is to make that thing quicker, clearer and harder to get wrong for whoever uses it.

*Is a direct judgment wanted?* Asking to have the Refiner take a look is what prompts the review, which the listing calls "plain-verdict."

*Does the current way feel clunky?* The plugin's description says it sets that path beside the better option and prices it "in your own numbers."

*Are there too many steps?* The listing describes "fewer steps with a sensible default and clear feedback."

*Have checks built up over time?* Each old check is considered separately, and it stays or goes according to its record.

*Is the work spread across several tools?* Folding scattered tools into one is part of the described approach.

*Can the person who actually uses the thing try the change?* The approach includes a short trial with the real user.

Where these questions describe the job, the plugin can be found at claude.com/marketplace/plugins/what-if-the-refiner-built-this. It includes one skill, named what-if-the-refiner-built-this.